`ant`, the Claude API CLI from Anthropic, can be installed on Windows by running the curl install command inside Windows Subsystem for Linux (WSL):

```bash
curl -fsSL https://platform.claude.com/install/ant.sh | sh
```

One condition follows from this setup. A developer who signs in with the CLI inside WSL should run their code in WSL as well, so that the code finds the sign-in.